**I'm an admin with access to the workspace, so why does the member list say zero?**

*I created a workspace through the Admin API, listed its members in Python, and got nothing back. Is the call broken?*

The result is correct. In a Claude Console organization, admins and billing users are implicit members of every workspace, and implicit members don't appear in `members.list()`. A fresh workspace therefore shows no one:

```python
members = list(client.beta.organization.workspaces.members.list(workspace.id))
print(len(members))  # 0 until someone is added explicitly
```

Everyone other than organization admins and billing users needs an explicit workspace role, such as `workspace_user`, `workspace_developer`, or `workspace_admin`. When you use this beta Python SDK call to review who can reach a workspace, count the admins and billing users in addition to the people it lists.